**Q: I assume I have to set up some extra integration before the TRES plugin's feedback skill can save anything. Right?**

No. The `tres-request-skill-update` skill in the TRES Finance plugin for Claude Code needs no additional setup. Its instructions say: "No extra configuration required — works for any user with a TRES API token." Having that token is the stated condition. The skill guides you through writing up your feedback about the plugin, its skills or the TRES MCP, and then saves it by calling a TRES MCP tool named `save_ai_conversation_feedback`.